Sometimes a claude.ai usage limit has interrupted a task, Claude Code is counting down to resume it after the reset, and you would rather it not resume. Pressing `Esc` with the prompt empty stops the countdown, and so does pressing `Ctrl+C`. A menu route exists as well: run the command below and choose **Don't continue automatically**.

```text
/rate-limit-options
```

You know the cancellation took effect when a line beginning `Automatic continue cancelled` appears. The automatic wait itself exists in Claude Code v2.1.234 and later, for interactive sessions on a claude.ai subscription login.